A developer at a landscaping firm set up a place for her scheduling agent to keep notes about clients, and she labelled it "test2" in a hurry. It now holds real notes, and she is considering building a new one just to get a sensible label.

She can edit the one she has. In the Claude API, that container is a memory store, and the beta Update a Memory Store endpoint, `POST /v1/memory_stores/{memory_store_id}`, changes an existing store. Its JSON body takes three parameters: `name`, `description` and `metadata`. Each of them is optional, so she includes the ones she wants to change:

```json
{
  "name": "client-notes",
  "description": "Notes the scheduling agent keeps about clients"
}
```

She puts the store's `memstore_...` ID in the path. The request fails with HTTP status 400 if the store is archived.